**Installing the controller without GitHub or `registry.k8s.io`**

A non-GKE cluster that cannot reach `registry.k8s.io` or GitHub can still get the Agent Sandbox controller for Claude Managed Agents sandboxes, using a manifest fetched elsewhere and an image copied into your registry. The copy must keep the original digest, or the controller sits in `ImagePullBackOff`. A later run that omits the copy sends the controller back to `registry.k8s.io`. With `IMAGE` taken from the script's `--help` and `COPY` as your registry's name for it, the flags are `--manifest` and `--image`:

```sh
docker buildx imagetools create --tag COPY IMAGE
sh sandboxes/kubernetes/install-agent-sandbox.sh --context CONTEXT --manifest sandbox-with-extensions.yaml --image COPY
```